**Can Claude rebuild a visual with a different input so I can compare?**

*Claude drew a three-panel orbit visual in my chat. I'd like to see the same setup for a comet. Must I describe everything again from scratch?*

There's no need to start over. Name the one thing to change and ask Claude to redraw the inline visual. Claude keeps the same panels and uses the different input, which lets you see what holds and what shifts. For your case, try: "Would this same speed-distance trade-off work for a comet with a really eccentric orbit? Rebuild the same visual with that orbit instead and show me what changes."